With structured outputs on Claude Platform, the shape of the response is the developer's choice: it is set by a JSON schema that travels along with the request. In the Anthropic Python SDK, a class derived from Pydantic's `BaseModel` can act as that schema. The class below describes a response with three fields:

```python
from pydantic import BaseModel


class Invoice(BaseModel):
    invoice_number: str
    customer_name: str
    total_amount: float
```

Given to `client.messages.parse()` as `output_format=Invoice`, it makes a supported model such as `claude-opus-5-6` answer with those fields.